**Saying "no hosts at all" in the Setup window**

While preparing a third-party (3P) deployment of Claude Desktop, an administrator wants an exported host list that is deliberately empty and not merely left blank. He has been hand-editing the export to get one.

Claude Desktop v2.37337.1 (2026-10-13) added a choice for this in the Setup window. When `coworkEgressAllowedHosts` (hosts that the agent's tools may reach) or `sshHostAllowlist` (beta, permitted SSH hosts) is empty, the window offers "Not set" or "Allow none". Picking "Allow none" saves and exports an empty list.

He should also check the spelling of `sshTransport` (beta), which selects the SSH engine. The same release changed it on every platform so that a value that cannot be read, such as a misspelling, counts as `builtin` instead of the default engine.